**All files go through our MCP server, with no separate storage. We can skip Anthropic's host approval for Claude file transfers, right?**

No. A Claude connector needs at least one approved host even when every file passes through its MCP server. Anthropic must approve the hosts that store your files, so request approval before you build on them.

Besides approved hosts, Claude can get files from your MCP server's own host, and it can send files there with `include` credentials. Anything else is refused: a URL on any other host, a URL on an IP address, or a URL on another company's storage or CDN host that all of its customers share. File transfers run on the experimental `io.modelcontextprotocol/files` extension.